**Where does double-spend detection get its data in the MongoDB Atlas fraud-review agent?**

*The Claude Managed Agents cookbook can flag a mandate as double-spent. What gets stored to make that possible?*

An AP2 receipt is written at approval time. When `record_decision` approves a transaction whose document has a `mandate_id`, the Python handler in your application hashes the `checkout_mandate_jwt` with SHA-256 and stores a receipt. Here `txn_doc` is the transaction document and `db` is the database:

```python
if txn_doc and txn_doc.get("mandate_id"):
    checkout_hash = hashlib.sha256(txn_doc["checkout_mandate_jwt"].encode()).hexdigest()
    store_mandate_receipt(
        db, txn_doc["mandate_id"], txn_doc["agent_pk"], checkout_hash, "approve"
    )
```

The receipt call takes the `mandate_id`, the `agent_pk`, the hash and "approve", and that stored receipt later powers double-spend detection. This handler writes no receipt for rejections or for transactions without a `mandate_id`.